Some problems call for sophisticated reasoning and careful planning, and for those a team may accept paying more and waiting longer for an answer. The Claude model family made for such complex scenarios carries moderate latency and higher cost in exchange for the greatest intelligence in the Claude lineup. That family is Claude Opus, which is offered alongside Claude Sonnet and Claude Haiku.